Avoiding the work of managing hosting on Netlify, Vercel or S3 is part of the pitch for one plugin in the Claude marketplace. Its listing says users can bring PowerPoint (PPT) and PDF artifacts to life with no such hosting to run, and can craft explainers, diagrams, visuals, presentations, proposals, slides and docs. That plugin, which shares HTML made in Claude as a link, is Send.